Billed output tokens can climb after a model migration on the Claude API. One cause to check is whether the workload used to run with no thinking and now targets a model where thinking is always on. A team planning that kind of move should allow for a possible rise in output spend and use effort, the main control over thinking cost on those models, to manage it.